**Q: If a customer's domain shows up on Anthropic's ZDR eligibility list, they're eligible, full stop. Right?**

A domain hit isn't sufficient. For zero data retention (ZDR) on Claude, what matters is whether the listed company is the one holding the agreement with you. There are three outcomes:

- **Domain matches:** Eligible if the legal name on the list is the company you have the agreement with. If it isn't, the list doesn't make them eligible.
- **Legal name matches, domain doesn't:** Eligible once you verify that it's the company with the agreement.
- **No match:** Not eligible through the list.

An end customer without a match still has two routes. Apply any eligibility criteria that Anthropic approved for you in writing, and check them again when a new version of the list comes out, since the list changes.